**Which tools does an agent need to produce output files?**

*I'm trimming my Claude Managed Agents toolset to the minimum. The job still has to leave a summary file for me to download. What must stay on?*

Keep either the `write` tool or the `bash` tool enabled. In Managed Agents (beta), one of the two is required for the agent to create output files, and you don't need both.

Output files are the ones the agent saves in `/mnt/session/outputs/`, which the Files API captures so that you can list and download them later. That capture happens automatically, but it only collects what the agent has written. With both `write` and `bash` turned off, the agent can't create the summary file, so there is nothing for you to retrieve.